**`spend_limits().effective()` in the Anthropic Rust SDK**

`effective()` is a beta sub-resource of `client.beta().organization().spend_limits()` in the Anthropic Rust SDK. Its `list` method takes `EffectiveListParams` and calls `GET /v1/organizations/spend_limits/effective`. Although it is nested under spend limits, the awaited value is `Page<BetaSpendSummary>`, so the items in the page are `BetaSpendSummary` values and not `BetaSpendLimit` values.

```rust
// params: EffectiveListParams
let summaries = client
    .beta()
    .organization()
    .spend_limits()
    .effective()
    .list(params)
    .await; // Page<BetaSpendSummary>
```